**We're migrating to a newer Claude model. I assumed `medium` means the same thing everywhere, so can I copy our effort setting across?**

That assumption doesn't hold. The token allocation behind each effort level can change between Claude models, so the same value of `output_config.effort` may buy a different amount of work after a migration. Default effort also differs by model, which means the old model's default isn't a reliable reference point either.

Look up the new model's own default effort and run a fresh sweep from there, testing your sample requests at the levels that model accepts with your `thinking` setting. Choose the level from those new pass rate and cost results instead of carrying the old one over.